Bedrock and AWS appear as two distinct entries among the platform clients of the Anthropic C# SDK, each shipped as its own NuGet package. For the AWS entry, the class name mirrors the namespace: `Anthropic.Aws` contains `AnthropicAwsClient`. The Bedrock entry breaks that pattern by adding the word "Mantle". A C# developer calling Claude on Bedrock imports `Anthropic.Bedrock` and uses `AnthropicBedrockMantleClient`.

```csharp
using Anthropic.Bedrock; // Bedrock client: AnthropicBedrockMantleClient
```